# Four extensions to the assistant-ui × Claude Managed Agents quickstart, compared

The CLAUDE.md of this quickstart, a Next.js chat app with a spreadsheet analyst agent, suggests four extensions. It tells Claude to offer them only after the base app works and to ask which ones, if any, the user wants. To change the analyst, you edit `agents/spreadsheet-analyst.md` and run a bare `ant apply --yes`. That publishes the edit as a new version, which the next session picks up. Exact shapes come from the `shared/managed-agents-*.md` docs of the `/claude-api` skill.

| Extension | What you add | What it does |
|---|---|---|
| Multiagent red-team pass | A `multiagent: { type: "coordinator", agents: [...] }` roster | The analyst hands its numbers to a reviewer that has no tools |
| Memory store | `resources: [{ type: "memory_store", ... }]` at session create | The analyst remembers per-dataset conventions across chats |
| MCP connector | An `mcp_servers` entry and an `mcp_toolset` | MCP tools become available behind the approval gate |
| `ask_user` human tool | A custom tool whose card renders buttons | A click supplies the tool's result |

The four ask different things of the interface. MCP tools default to `always_ask`, so they set off the approval gate the app already has with no further work. The red-team pass needs more. Its handoff events, `session.thread_created` and `agent.thread_message_sent/received`, already arrive on the stream, but the reducer that turns events into messages currently ignores them, so a rendering branch must be added. The `ask_user` card answers `user.custom_tool_result` from the user's click through assistant-ui's `addResult`, whereas the existing `show_chart` tool answers automatically.